An admin who writes guidance for @Claude in a single Slack channel's agent scope, the overlay bound to that channel, is adding to the end of existing text. The organization's text comes first, the workspace's follows, and the channel's is placed last, with nothing from the parents replaced. This concatenation is how the custom instructions field inherits, as documented in the `config-guide` skill of Anthropic's claude-tag-troubleshoot plugin.